Editors using a newsletter-digest tool notice slow archive searches that keep running for a subagent that has already finished. The client waits for a result event that never arrives.

When the Claude Managed Agents server closes a subagent's tool call, the session stream can show only the status of that subagent's thread. The TypeScript reference custom tool loop (`@anthropic-ai/sdk` 1.19.0 or later, beta namespace) therefore cleans up on thread status:

```typescript
function dropThread(threadId: string) {
  for (const call of calls.values()) {
    if (call.session_thread_id === threadId) calls.delete(call.id);
  }
}
```

`calls` maps call IDs to pending tool-call events. The loop calls `dropThread(event.session_thread_id)` on every `session.thread_status_terminated` event. On `session.thread_status_idle` it does so only when `stop_reason.type` is something other than `requires_action`; with `requires_action`, the thread's calls stay pending. Once a call is dropped, its running task is aborted.